**The string an MCP client must leave alone**

When a Model Context Protocol (MCP) server answers with an `InputRequiredResult`, meaning it needs more input to finish, the result can include a string in which the server has encoded context for itself. The client echoes it back on the retry. Looking inside it, parsing it, changing it or assuming anything about what it holds is forbidden at MUST NOT level by the 2026-07-28 specification. This optional, opaque field of the Multi Round-Trip Requests (MRTR) pattern is `requestState`.